Callum is onboarding at an accounting software company and installed a Claude Code plugin from the team's marketplace, the catalog Claude Code installs plugins from. A line says its included server wasn't started, and he is hunting for somewhere to enter the missing details.

The line is `Bundled MCP server "<name>" was not started: it needs configuration`. It appears when a required setting of the plugin's MCPB bundle is unsaved or fails the bundle's validation. For a plugin from a marketplace:

1. Type `/plugin` in the session and open the **Installed** tab.
2. Select the plugin and choose **Configure**.
3. Supply the values and save.

After the save, `/plugin` closes and Claude Code reloads plugins. The server starts once that reload applies. Claude Code versions before v2.1.285 skipped the server without showing the line.